**Claude for Education**

Claude for Education is a version of Claude tailored for higher education institutions. At launch it came with Learning mode and with new programs for students. It also launched with campus-wide access at three institutions: Northeastern University, the London School of Economics and Political Science, and Champlain College.